Workspace trust in Claude Code is the approval you grant to a directory through the workspace trust dialog. Before you grant it, Claude Code holds back some of the content that the directory's repository supplies. Examples include project allow rules, the permission rules that let a tool invocation go ahead, and marketplaces, the catalogs that list plugins, when they come from `.claude/settings.json`.